Two breweries merged, and the taproom-assistant app that serves them must reflect the new company name. The developer's sync job sends blanks as `null` for anything it no longer knows, and the Claude API answers with a `400`.

The job is updating a user profile, the Claude Platform record for an end customer, through `POST /v1/user_profiles/{id}`. That endpoint is meant for changes in details or account status, such as a rebrand or a suspension, and it alters only the fields included in the request.

Sending `name` or `access_type` replaces the stored value. Inside `external_user_details`, each field sent replaces its own stored value, but none can be cleared, because `null` is rejected with a `400`. The fix is to send the new `name` and leave unknown fields out of the request entirely.